# Questions and Answers: Scope of the algorithmic-art Skill

**Where is the skill found?**
It is defined in `skills/algorithmic-art/SKILL.md` in anthropics/skills, Anthropic's GitHub repository of skills for Claude. A skill is a folder of instructions, scripts and resources that Claude loads dynamically for a specialized task.

**What does it make, and with what?**
It makes algorithmic art in p5.js, with seeded randomness and interactive parameter exploration.

**Which requests call for it?**
The skill's description names five: creating art using code, generative art, algorithmic art, flow fields and particle systems. A user who asks for a flow field piece or a particle system is making the kind of request that the description covers.

**Does it direct Claude to reproduce an existing artist's work?**
No. The description says: "Create original algorithmic art rather than copying existing artists' work to avoid copyright violations." Copyright is the stated reason for requiring originality.

**How closely is Claude told to follow the user's input?**
The skill describes what Claude receives as subtle input or instructions to take into account. Claude is to use it as a foundation, and the skill says that it "should not constrain creative freedom." From that input Claude is told to create an algorithmic philosophy, which is a generative aesthetic movement, and then express it in code.

**What balance should the code strike between generation and parameters?**
The skill sets the target for the p5.js sketches at "90% algorithmic generation, 10% essential parameters."